**Server restart on self-hosted Claude Managed Agents**

A restart of the servers is the point until which event streams opened by a leaked key or a leaked worker token can stay open. It carries a serious side effect: a server that has no database is erased by a restart. Streams opened with a single sign-on token follow a different rule, ending a minute after that token expires. Weigh these facts when you revoke and replace credentials after stopping a sandbox.